**"My subagents got quicker, so the change is a win"**

*A developer reporting results:* I lowered the effort setting on the subagents in my Claude API literature-review agent. Each one now returns sooner and costs less. Ship it? And my cost cap only concerns the main agent, correct?

*Answer:* Not yet, and no. Picking a model and effort level for subagents (separate requests that each handle one subtask) is a decision apart from the main agent's settings, and matching them to the subtask is right. The verdict, however, comes from the whole task: its seconds, its quality and its cost, not the subagents' own numbers. Run the full review on your eval and compare those three. The cost limit covers the entire configuration, meaning the main agent and all subagents together.